**Q: Tenant admin here, Claude for government. Can't find the tiers list anywhere in my view. Where is it?**

The Tiers page lives in the organization admin portal, not the tenant view. As a tenant administrator, click **Switch to org view** in the footer of the tenant view, then go to **People > Tiers**.

That page is where organization owners review and manage seat tiers, the bundles of allowed Claude models and spend allowances that users are placed on. It lists the tiers available to the organization. If a tier you expected is missing, look below the list: a switch there also shows the tiers that the organization has no seats on.